Changing a setting doesn't bring certain Claude Enterprise features back. An admin can enable the Slack product and Claude will go on declining requests there. Organization settings have no effect on Claude smart reports or on the beta Claude Code contribution metrics from GitHub, both of which remain disabled. Thumbs-up and thumbs-down ratings are unavailable to members as well. The common reason is that the organization has a customer-managed encryption key (CMEK).